Pre-warming, a part of Claude prompt caching, means filling the cache in advance. The application sends its system prompt or tool definitions to the Claude API so that they are already cached when a user triggers a real request. Doing so can reduce the latency penalty that a cache miss adds to the first user interaction. For latency-sensitive applications the effect is a lower time-to-first-token (TTFT), the time until a response starts arriving.